**Two compaction shapes that lack a natural append-only form**

Keep-tail and background compaction have no natural append-only form when a client performs them alone. That is a problem for Claude models with preserved thinking, like Claude Sonnet 5.5, since they tie each thinking block to the exact history before it. A newer Claude API beta fills the gap and gives a product one more scheme to measure, provided the chosen model and platform support it, which needs checking first. The feature is on-demand compaction, and its beta name is `compact-2026-09-04`.